A new principal investigator notices that he decides case by case, usually in a hurry, whether to paste a draft or a results table into an AI chat. He has no consistent view of what role the AI should play in his work either.

"Lay the groundwork," a section of the Claude Academy course AI Fluency for Scientists (beta), addresses this. It teaches that planning comes before giving an AI your work. The plan has two parts: how you will collaborate with the AI, and what data you feel comfortable sharing with it. After finishing, the investigator will understand different approaches to collaborating with AI and will have rules for what he wants to share, which can replace his hurried individual decisions.